**My LLM gateway is at `localhost` on my laptop. If I open an SSH session from the Claude desktop app, the requests pass back through my laptop, right?**

No. In an SSH session started from the Claude desktop app with a gateway configuration, the remote machine makes the connection to the gateway itself. A gateway at `localhost` on your computer therefore doesn't work for SSH sessions.

Another route is to run the Claude Code CLI on the remote host, with `ANTHROPIC_BASE_URL` and the gateway credential set there.

If you stay with the desktop app, remember that SSH sessions under a gateway configuration need Claude Desktop v1.40609.0 or later and stay off until the hosts are listed in the `sshHostAllowlist` key of the third-party inference configuration.